# Short quiz: operating a Claude Enterprise MCP tunnel

**1. A script runs `helm upgrade` with `--reuse-values` after you remove a route. What can go wrong?**

Helm can hold on to the removed route. Supply the entire file with `-f values.yaml` and leave `--reuse-values` out.

**2. You recreated the Docker Compose containers, and the proxy's log never shows `mcp-proxy listening`. What is the first command?**

`docker compose stop tunnel-client`, so that the host receives no requests. Fix the error next, then repeat the full command from the install's deployment directory:

```bash
docker compose stop tunnel-client &&
  docker compose up -d --force-recreate mcp-proxy tunnel-client &&
  sleep 5 && docker compose logs mcp-proxy
```

**3. Where does the chart digest of a new release go in Argo CD 3.1 or later?**

It goes in `targetRevision`, and only once the upgrade's checks have passed.

**4. How does the answer change on an Argo CD version before 3.1?**

You copy the verified chart into a registry under your control that has immutable tags, then set the chart's exact version. The checks still come first.

**5. A step offers Helm instructions but nothing for Argo CD. What does an Argo CD operator do?**

The operator follows the Helm instructions. The rule also holds for `kubectl apply`, Kustomize included.

**6. A Helm command says `mcp-tunnel`, but your install has another install name. Do you type it as written?**

No. Unless a step says otherwise, `mcp-tunnel` and `values.yaml` are what Helm commands assume. Put your install name in place of `mcp-tunnel` in every step and command, in linked procedures as well.